**Q: I assumed Claude produces the embeddings in the cookbook's contextual retrieval example. Is that right?**

No. In the Claude Cookbook contextual retrieval guide (September 13, 2024), Claude writes the short context that situates each chunk in its document, and Voyage AI produces the vectors. The Python `ContextualVectorDB` class sends texts to the `voyage-2` model 128 at a time, then flattens the batches into one list:

```python
batch_size = 128
result = [
    self.voyage_client.embed(texts[i : i + batch_size], model="voyage-2").embeddings
    for i in range(0, len(texts), batch_size)
]
self.embeddings = [embedding for batch in result for embedding in batch]
```

Here `self.voyage_client` is a `voyageai.Client`, and each entry of `texts` is a chunk with its generated context placed in front.